"What exactly can it do with my files?" asks a graduate student whose thesis drafts and datasets live in Dropbox. She wants the full list of actions before she links the account to Claude.

The Dropbox connector for Claude provides 19 tools, the named actions available through it:

- `check_job_status`
- `copy`
- `create_file`
- `create_file_request`
- `create_folder`
- `create_shared_link`
- `delete`
- `download_link`
- `fetch`
- `file_preview`
- `get_file_metadata`
- `get_file_request`
- `get_shared_link_metadata`
- `list_file_requests`
- `list_folder`
- `list_shared_links`
- `move`
- `search`
- `who_am_i`

The list shows her that the connector goes beyond looking things up. Alongside `search`, `list_folder` and `file_preview`, it includes tools that change her Dropbox content, such as `create_file`, `copy`, `move` and `delete`. All of them operate within her existing Dropbox permissions, since Claude only works with files she already has access to.